**A loop I can paste: print as it arrives, save the whole reply after**

*Demo tomorrow. The audience should watch Claude's answer appear, then I store the full message. One API request, C#. Code, please?*

This Claude API C# SDK pattern does both, where `parameters` is your `MessageCreateParams`:

```csharp
var aggregator = new MessageContentAggregator();
await foreach (RawMessageStreamEvent streamEvent in client.Messages.CreateStreaming(parameters).CollectAsync(aggregator))
{
    if (streamEvent.TryPickContentBlockDelta(out var delta) &&
        delta.Delta.TryPickText(out var text))
    {
        Console.Write(text.Text);
    }
}
Message message = aggregator.Message();
```

The `if` prints each text fragment live. Meanwhile the aggregator collects the events, and `aggregator.Message()` returns the final `Message` after the loop. Resist adding `.Aggregate()` on the same stream afterward, as each pass over a stream sends a new request.